# Bug report: `KeyError` when Claude's text editor tool writes a docstring

**Component.** A Python function that executes calls to the text editor tool (`str_replace_based_edit_tool`, type `text_editor_20250728`). Claude requests file operations through the Messages API, and this function receives the `input` object of each request.

**Symptom.** Writing new files worked, but adding a docstring to an existing module raised `KeyError: 'file_text'`.

**Faulty code.**

```python
def new_text(tool_input):
    return tool_input["file_text"]
```

**Input that passed.** The `create` command makes a brand-new file. Its destination is in `path` and its content is in `file_text`:

```json
{"command": "create", "path": "test_primes.py", "file_text": "import unittest\nimport primes\n..."}
```

**Input that failed.** The `insert` command adds text to a file that already exists. This call places a module docstring at the top, which is what `insert_line` 0 signifies:

```json
{"command": "insert", "path": "primes.py", "insert_line": 0, "insert_text": "\"\"\"Module for working with prime numbers.\n...\"\"\"\n"}
```

**Cause.** The author generalized from `create` and assumed that `file_text` was shared by all commands that modify files. Each one names its text differently:

| Command | Parameter holding text |
|---|---|
| `create` | `file_text` |
| `insert` | `insert_text` |
| `str_replace` | `old_str` (text to replace) and `new_str` (replacement) |

A `str_replace` call would have raised the same exception.

**Fix.** Select the key from the value of `command`:

```python
NEW_TEXT_KEY = {
    "create": "file_text",
    "insert": "insert_text",
    "str_replace": "new_str",
}

def new_text(tool_input):
    return tool_input[NEW_TEXT_KEY[tool_input["command"]]]
```

The table omits `view`, which only reads and carries no text to write. Callers handling `str_replace` still need `old_str` to know what is being replaced.